A freelance web developer named Tomasz moves between six client repositories in a typical month. He wants the same look and keyboard behavior in Claude Code in all of them, and he had planned to paste a copy of his preferences into each project.

One file does the job. Personal Claude Code settings go in `~/.claude/settings.json`, and from there they apply to every project he opens. Tomasz saves the two preferences he cares about:

```json
{
  "editorMode": "vim",
  "theme": "light-daltonized"
}
```

These give him Vim keybindings in the prompt and the colorblind-friendly light theme. He doesn't need to fill in every available key, because anything not listed in the file keeps its default. The file has to be valid JSON without comments, since Claude Code doesn't accept comments in a settings file.